All the tests pass on an open-source maintainer's new parser, but he worries that the code was shaped to satisfy the tests. His next feature is also large, with clear design, build and test stages.

Anthropic's guide to Claude Code subagents covers both concerns. A subagent is an isolated Claude instance with its own context window. Before he commits, the guide recommends having an independent subagent verify that the implementation isn't overfitting to tests or missing edge cases, which catches issues that familiarity with the code might obscure. For the next feature, the guide recommends subagents for pipeline workflows, meaning sequential stages with clear handoffs: design, then implement, then test. Each subagent concentrates on its own phase, without context from the other stages creating noise. He can ask Claude for either arrangement in conversation.